**Shell commands that run on your side, with ZDR eligibility**

Zero data retention, abbreviated ZDR, is something that individual Claude Platform features may be eligible for. Among the eligible features is the one that lets Claude name shell commands while the developer's own environment carries them out. One caveat goes with that status: Covered Models are subject to restrictions. The feature in question is the bash tool, a client-side tool whose current version is `bash_20250124`.